**`client.beta.messages.tool_runner` in the Claude Cookbook zoom-tool notebook**

`client.beta.messages.tool_runner`, in the beta namespace of the Anthropic Python SDK, drives the agentic loop in the Claude Cookbook notebook "Giving Claude a zoom tool for reading fine image detail" (published November 22, 2025). Whenever Claude asks for a closer look at an image region, the runner calls the `zoom` function and feeds the magnified crop back. The exchange ends when Claude answers or after `max_iterations`, which guards against runaway loops.

```python
runner = client.beta.messages.tool_runner(
    model=model,
    max_tokens=8192,
    tools=[zoom],
    messages=messages,
    max_iterations=20,
)
```

Here `zoom` is the notebook's crop-and-magnify function, decorated with `@beta_tool`.